Getting an answer out of an investigation record can mean going back through every entry in the log. When an attorney needs to query that record without re-reading all of it, the Employment Counsel Plugin (`employment-legal`) in Anthropic's claude-for-legal GitHub repository offers a skill meant for that situation. The skill is `investigation-query`, which answers questions against an open investigation log.